# How to generate a Claude Code productivity report with Linear

The Claude Code ROI Measurement Guide, the GitHub repository anthropics/claude-code-monitoring-guide, covers telemetry, cost, productivity and return on investment (ROI) for Claude Code. Its file report-generation-prompt.md holds a prompt for producing comprehensive productivity reports through Claude Code's Linear MCP integration, the connection that lets Claude Code draw on a team's data in Linear.

**Step 1: Configure the Linear MCP server.** The prompt depends on this server, so add it before anything else:

```bash
claude mcp add linear -s user -- npx -y mcp-remote https://mcp.linear.app/sse
```

**Step 2: Run the prompt with `claude -p`.** The whole prompt is passed as one double-quoted shell string. It tells Claude to use the Linear MCP to analyze the team's velocity for the last sprint, and to combine that analysis with Claude Code metrics written into the prompt as JSON. Every double quote inside that JSON is escaped as `\"`. The shortened version below keeps three of the sample metrics and leaves out the numbered list of report parts:

```bash
claude -p "Using the Linear MCP, analyze our team's velocity for the last sprint and combine with these Claude Code metrics:

{
  \"claude_code_sessions\": 42,
  \"total_cost\": 103.45,
  \"pull_requests\": 23
}

Use Mermaid diagrams for visualizations. Reference specific Linear ticket IDs where relevant."
```

The numbers are sample values and should be adjusted to match your own telemetry data.

**Step 3: Look at the example report.** The repository keeps a report generated by this prompt in sample-report-output.md.